An invoicing product has an admin screen listing its agents, with a column showing when each was retired. The developer planned to record that date in his own database at the moment someone clicks the retire button.

Claude Managed Agents (beta) supplies the timestamp. Archiving an agent makes it read-only, can't be undone, and blocks new sessions from referencing it while existing sessions keep running. The response to the archive call sets `archived_at` to the time of archiving. With the Python SDK:

```python
archived = client.beta.agents.archive(agent.id)

print(f"Archived at: {archived.archived_at.isoformat()}")
```

The field's name depends on the SDK language. Java and PHP call it `archivedAt`, and C# and Go call it `ArchivedAt`. The admin screen can take its date from this response field.